**`terminated` threads and late tool results**

`terminated` is the status of an archived thread in a Claude Managed Agents session's thread list (beta). Once the server has archived a workflow run's thread, a tool result for one of its calls has no effect and can return 400. When a tool result gets a 400, look up the call's thread in the list. A `terminated` status means that the result came too late, so drop it. Tool confirmations differ: a late one returns 200, and that response doesn't mean that the tool ran.